**Building a fallback-rate metric: which field should I count?**

*I want a dashboard number for how often a backup model runs. Claude API, server-side fallback beta. I assumed the response's `model` just echoes my request.*

It isn't an echo. With server-side fallback (beta header `server-side-fallback-2026-07-01`), where a refused request passes to another model, the top-level `model` names whichever model produced the returned message. A request for `claude-fable-5` can come back with `"model": "claude-opus-4-8"`.

For the metric, count responses whose `usage.iterations` array contains an entry of type `fallback_message`. That entry is the signal that a fallback model ran:

```json
{
  "type": "fallback_message",
  "model": "claude-opus-4-8",
  "input_tokens": 412,
  "output_tokens": 264,
  "cache_read_input_tokens": 0,
  "cache_creation_input_tokens": 0
}
```

When the requested model answers on its own, that entry is absent and `content` holds no `fallback` blocks.